# The shape of a request to the beta Claude Messages API

The beta Messages API, part of the Claude API, creates a message through one endpoint: `POST /v1/messages`. The caller sends a structured list of input messages containing text, images or both, and the model replies by generating the next message of the conversation. The same endpoint serves a one-off question and a multi-turn conversation. Multi-turn use is stateless: the earlier turns travel in the request itself.

Those turns go in the `messages` body parameter. Every entry must be an object with two keys, `role` and `content`. The smallest case is a single `user` message:

```json
[{"role": "user", "content": "Hello, Claude"}]
```

A longer exchange lists both `user` and `assistant` messages in order:

```json
[
  {"role": "user", "content": "Hello there."},
  {"role": "assistant", "content": "Hi, I'm Claude. How can I help you?"},
  {"role": "user", "content": "Can you explain LLMs in plain English?"}
]
```

One request may hold at most 100,000 messages. A system prompt has its own place in the request body, the top-level `system` parameter, which sits alongside `messages`.

Four optional headers are accepted by the beta endpoint:

| Header | Type |
|---|---|
| `anthropic-version` | string |
| `anthropic-beta` | array of beta values |
| `anthropic-user-profile-id` | string |
| `anthropic-workspace-id` | string |

Of the four, only `anthropic-beta` takes an array; the other three each take a single string.